**The orchestrator's system prompt**

The system prompt of `search-orchestrator`, the planning agent in the Claude Cookbook orchestrator-pattern notebook for Claude Managed Agents (beta), lays out how delegation proceeds. The orchestrator splits the research question into focused sub-questions and gives each to a worker through `create_agent`, running several workers in parallel when the sub-questions are independent. After a report arrives, it can ask for more with `send_to_agent`. A worker that returns an infrastructure error, such as a rate limit or timeout, has its sub-question re-assigned to a fresh worker. No conclusion is drawn before every worker has reported.